**Q: Claude has one tool that searches the web and another that retrieves a page. Cost-wise, are they interchangeable?**

They aren't. On the Claude API, the web search tool carries a usage fee of $10 USD per 1,000 searches, charged on top of token costs. The web fetch tool has no usage fee: you pay only standard token costs for the fetched content that becomes part of the conversation context.

Take a month with 2,000 calls to each tool. The 2,000 searches add $20 in fees plus tokens for the search-generated content. The 2,000 fetches add $0 in fees, and their entire cost is the tokens for the content that was pulled in.